**Can't share my plugin with a whole group. Claude Enterprise. Why?**

Two things need to be on, and the first starts out off. Share with groups is the setting that lets members hand a skill or plugin to an entire group, and it is disabled by default. The receiving group must also have "Share resources with this group" turned on, so enabling Share with groups doesn't open up a group that lacks that option. Ask your admin to check both. Passing a skill or a plugin you made to specific named colleagues falls under a different control, Skill sharing.